**Building a one-month query for remote sessions, parameter by parameter**

A request for "all cloud sessions from June 2026" maps to the Compliance API's remote session list, available to Claude Enterprise organizations (coverage of some products is in beta). Remote sessions include Cowork work started on claude.ai web or mobile, tagged `cowork_remote` in `product_surface`, and Claude Tag work started in Slack, tagged `claude_tag`. Anthropic-managed environments host them, though a self-hosted runner pool can run Claude Tag sessions.

```bash
curl --fail-with-body -sS -G \
  "https://api.anthropic.com/v1/compliance/apps/sessions/remote" \
  -H "x-api-key: $ANTHROPIC_COMPLIANCE_ACCESS_KEY" \
  -H "anthropic-version: 2026-10-21" \
  --data-urlencode "created_at.gte=2026-06-01T00:00:00Z" \
  --data-urlencode "created_at.lt=2026-07-01T00:00:00Z" \
  --data-urlencode "limit=100"
```

**Time.** `created_at` accepts `gte`, `gt`, `lt`, and `lte` with RFC 3339 timestamps. Here `gte` includes the first instant of June and `lt` stops before July.

**Organizations.** The request omits `organization_ids[]`, so it spans every claude.ai organization that the Compliance Access Key can read. As many as 500 values can narrow it.

**Users.** It also omits `user_ids[]`. That parameter takes 1–10 values and would exclude agent-owned sessions, which would not fit the word "all".

**Tasks.** No parameter filters on `scheduled_task_id`.

The result answers "created in June", which differs from "active in June". A run of a Cowork scheduled task may continue an existing session instead of opening a new one. In that case `created_at` remains the moment the session began, so a June run inside a session created in May falls outside this window. Such a run also leaves the session's `scheduled_task_id` as it was.